Issuer records can be edited after setup, and a Workload Identity Federation configuration for the Claude API can drift as a result. With Microsoft Entra, the tenant is already fixed by the issuer URL, for example `https://login.microsoftonline.com/<TENANT_ID>/v2.0`. A second check inside the federation rule keeps the tenant pinned even if that record changes. You add this defense-in-depth layer by setting `claims.tid` to your tenant ID, in addition to the rule's other matches:

```json
"tid": "<TENANT_ID>"
```